**`allowed_domains` in Claude's web search tool**

The `allowed_domains` field limits Claude's built-in web search tool to specific domains. It is added to the tool's schema alongside `type`, `name` and `max_uses`, and its value is a list of domain names. This Python schema from the Claude Academy course "Claude with Google Cloud's Vertex AI" confines searches to nih.gov:

```python
web_search_schema = {
    "type": "web_search_20250305",
    "name": "web_search",
    "max_uses": 5,
    "allowed_domains": ["nih.gov"]
}
```